The token-exchange sample, run from inside a labeled pod, is the check for an Azure Kubernetes Service (AKS) setup that uses Entra Workload Identity with the Claude API. The pod obtains a Microsoft Entra access token and exchanges it at `POST /v1/oauth/token` under Workload Identity Federation. When the configuration is right, the response status is `200`, the `access_token` starts with `sk-ant-oat01-`, and `expires_in` carries a value measured in seconds.